Searching the output for the word `MISMATCH` is how a beekeeping advisor's developer decides whether captured Claude Sonnet 5.5 conversations are healthy. The search finds nothing, but the script's exit status still reports a problem.

The script is `prefix_diff.py`, which compares consecutive request bodies under the rules of preserved thinking, the Claude API check on replayed `thinking` blocks. Its `MATCH` or `MISMATCH` verdict leaves the thinking blocks themselves out of the content comparison. They are reported separately, in the `!` chain line printed as `CHAIN-BREAK`.

A pair can therefore show `MATCH` while its thinking blocks came back changed in a way the API rejects. `CHAIN-BREAK` is a break and counts in the exit status; it is not a warning. The developer's filter should catch both words, and each chain line should be read alongside the verdict for that pair.